Dmitri's client has branching logic: send the saved position only after an outage, and withhold it on routine renewals for fear of receiving old events twice.

The MCP Events Extension (SEP-3415, 2026-10-05) makes the branch unnecessary. A `cursor` is an opaque, server-defined position that lets a client resume. When `events/subscribe` targets an existing webhook subscription key, the server treats the supplied `cursor` as the client's last persisted position. If the subscription is live and the cursor is at or behind the in-flight position, it is a no-op. If the subscription has lapsed or the server restarted, delivery starts or restarts from it. Replay is optional per event type.

The server does not store the value beyond initiating delivery. Dmitri's client should persist the most recent cursor and pass it on every refresh.